**Q: I changed `instructionFiles` partway through a Claude Code session. When does it kick in, and what if I mistyped the value?**

Changing `instructionFiles`, the option of Claude Code's built-in agents-md plugin that decides how `AGENTS.md` and `CLAUDE.md` are loaded, reloads the plugin's module. The next context the engine builds then carries the new mode's files. That context comes with the next turn after the reload, a new conversation, `/clear` or a compaction.

A hand-typed value outside the four allowed ones (`claude-md`, `claude-md-or-agents-md`, `claude-md-and-agents-md`, `managed-only`) is reported once in the transcript. It then reads as the default, `claude-md-or-agents-md`.